**Our IT team handles both a Claude Enterprise workspace for staff and a separate Claude Console account for our app. Is there one API that controls per-person spending in both?**

No. The Spend Limits API covers only the Claude Enterprise side, and Claude Platform (Claude Console) organizations cannot use it. For the Enterprise organization, it does three jobs. It sets a spend limit on each member. It shows where each member's limit is inherited from, so you can tell why someone has the cap they have. It also lets you review members' requests for a higher limit and act on them. Point your automation at the staff organization, and leave the Console account out of that script.